**A coworker sees her Google Doc right next to the Claude chat, and I don't get that side view at all. What am I missing?**

That side view is the pane where Claude edits Google Docs, Sheets, and Slides live, and it works in two setups. One is Claude on the web in the Chrome browser. The other is Claude Desktop with the built-in browser turned on. If you use a different browser, or Claude Desktop with the built-in browser off, look at the card that appears in the chat for each file Claude creates or edits. Select "Open in Google" on that card to open the file in your regular browser.